**Q: Quitting and relaunching Claude Desktop after every widget tweak is wearing me out. Could I preview an MCP widget in a normal browser tab by faking the host?**

You can, and the `build-mcp-app` skill in Anthropic's `mcp-server-dev` plugin describes this dev loop. Serve the widget HTML at a plain GET route such as `/widget-preview`. Replace the `/*__EXT_APPS_BUNDLE__*/` placeholder, where the real ext-apps bundle normally goes, with a fake `globalThis.ExtApps` shim. The shim's `connect()` fires `ontoolresult`, the handler that receives tool results, from a `payload` query parameter:

```ts
app.get("/widget-preview", (_req, res) => {
  const shim = `globalThis.ExtApps={applyHostStyleVariables:()=>{},App:class{
    constructor(){this.h={}} ontoolresult;onhostcontextchanged;
    async connect(){const p=new URLSearchParams(location.search).get("payload");
      if(p)this.ontoolresult?.({content:[{type:"text",text:p}]});}
    getHostContext(){return{theme:"light"}}
    sendMessage(m){console.log("sendMessage",m)} updateModelContext(){}
    callServerTool(){return Promise.resolve({content:[]})} openLink(){} downloadFile(){}
  }};`;
  res.type("html").send(widgetHtml.replace("/*__EXT_APPS_BUNDLE__*/", shim));
});
```

Open `http://localhost:3000/widget-preview?payload={"rows":[...]}` and iterate with ordinary devtools.